The `AssumeRoleWithWebIdentity` event in CloudTrail is what to look up when Claude Tag reports `injection failed` (HTTP 502) for an AWS role connected through federated agent access. Search for the role's event in the US East (N. Virginia) region or in a multi-region trail, and allow for log delivery delay. Finding no new event can mean that Claude reused credentials from an earlier sign-in, unless the reason says that the sign-in was refused.